Tearing down a staging stack at a meal-kit delivery company is one command, and it destroys everything the stack created, encryption keys included. A developer notices that one of those AWS KMS keys is also attached to the workspace that runs the menu-suggestion assistant, and he assumes support could restore anything lost.

That assumption is wrong for customer-managed encryption keys (CMEK) on Claude Platform on AWS. If the KMS key attached to a workspace is deleted, Anthropic can't recover the data that the key protects.

Moving the workspace to a different key before the teardown isn't possible either, since an attached key can't be removed or replaced. The workable fix is to take this key out of the set of resources that the teardown destroys, so that it keeps existing in AWS KMS.